**Empty model picker after Claude for Government sign-in**

When a user signs in to Claude Desktop successfully yet has no models to pick, leave the device's configuration alone, since it is fine. The picker lists the models for the user's seat tier, and either the user lacks one or Claude for Government offers none of its models. Ask an organization owner to review two portal pages: Users for the seat tier, and Seat tiers for its models. This problem can also surface as a **Your organization's settings can't be used** or **Configuration can't be used** banner whose **Copy report for IT** or **Details** text reports no usable models from the provider.